After copying a colleague's shell profile onto his new laptop, Samir finds that Remote Control is unavailable in Claude Code. Scanning the borrowed file, he notices this line:

```bash
export CLAUDE_CODE_DISABLE_FEATURE_FLAGS="1"
```

That line explains the symptom. In Claude Code v2.1.319 or later, setting `CLAUDE_CODE_DISABLE_FEATURE_FLAGS` to `1` turns off feature-flag fetching. With the variable set, Remote Control and the other features that need feature-flag fetching are unavailable. Samir deletes the line, opens a new terminal so the exported value is gone, and starts `claude` again.

The variable has a narrower reach than his colleague assumed. It does not stop telemetry: telemetry event logging stays on unless `DISABLE_TELEMETRY` is also set.